# Beta header audit for a move to Claude Sonnet 5.6

Beta headers opt a Messages API request into features that are in beta. Several of them change meaning when the model becomes `claude-sonnet-5-6`, so search your client code for each one below.

| Header | Behavior on Claude Sonnet 5.6 | Action |
|---|---|---|
| The beta header of an earlier computer use tool | Earlier tool versions return a 400 error | Remove it, and replace the tool with `computer_toolset_20260801` |
| `fine-grained-tool-streaming-2025-05-14` | Returns a 400 error alongside the computer use toolset | Remove it |
| `structured-outputs-2025-11-13` | Without it, the deprecated `output_format` parameter returns a 400 error | Move the value to `output_config.format` |
| `output-300k-2026-03-24` | Doesn't raise the output limit | Cap batch `max_tokens` at 128,000 |
| `thinking-binding-controls-2026-08-01` | Needed to send `"drop_block"` | Add it when an edit to earlier turns is unavoidable |

**Computer use.** Swapping the tool is only part of the work. The request and the agent loop need updating too, because the toolset lets Claude Sonnet 5.6 send several actions in a single turn. User-defined tools that relied on the streaming header each get `eager_input_streaming: true` instead.

**Structured outputs.** The `output_format` row concerns code coming from Claude Sonnet 4.5 or Claude Haiku 4.5.

**Batches.** An oversized `max_tokens` doesn't block batch creation. The batch is created, and each request above 128,000 gets an `errored` result. Divide longer output among several requests.

**Edits.** One case that calls for the last header is renaming an MCP connector server mid-conversation. You change the name in `mcp_servers`, in `tools`, and in the `server_name` of every `mcp_tool_use` block that you send back. Since that rewrites earlier turns, keep `prefix_mismatch_behavior` at `"drop_block"` until the conversation ends.